Skepticism about code generation tools persisted among Vanta's engineers after they had tried alternatives, VP of Engineering Iccha Sethi said. What changed their view, in Sethi's account, was code quality: "The high-quality code produced by Claude 3.7 Sonnet has built genuine trust among our engineers in AI coding tools, showing these solutions are truly effective." The developer productivity gains Vanta reported came from pairing Cursor with Claude 3.7 Sonnet.